Spend limits on a self-serve Claude Enterprise plan operate alongside the credit balance, the pool of prepaid credits that the whole organization shares. The two are separate constraints. When a user hits their individual limit or the organization limit, that user's usage stops even if credits remain in the pool. Owners can adjust the limits at any time, in Organization settings > Usage.